The cold-call-prep skill in the Law Student plugin of Anthropic's anthropics/claude-for-legal repository spells out three of its question categories as follows. Reasoning questions ask why the court decided as it did, which arguments it rejected, and what any dissent argued. Application questions ask whether changing a fact changes the outcome, how the case compares to a prior case in the syllabus, and what the limiting principle is. Policy questions ask what policy the court is protecting, whether the rule makes sense, and what alternatives exist.